**`xn--` (Punycode) names in agent web tool lists**

`xn--` starts the Punycode form of an internationalized domain name, and it is the form that Claude Managed Agents (beta header `managed-agents-2026-04-01`) requires for such names in `allowed_domains` and `blocked_domains`. The reason is the character set: a `web_search` or `web_fetch` domain may contain only ASCII letters, digits, hyphens, underscores and dots. The value must also be a registrable domain name or a subdomain of one. Credentials, whitespace, and any label that begins or ends with a hyphen cause a rejection.